Removing chart junk from a matplotlib figure can be done by hiding two of its spines, the lines that frame the plot:

```python
ax.spines['top'].set_visible(False)
ax.spines['right'].set_visible(False)
```

After that, `plt.tight_layout()` is called and the image is written to a PNG file with `dpi=150` and a tight bounding box:

```python
plt.tight_layout()
plt.savefig('chart_name.png', dpi=150, bbox_inches='tight')
```

These lines come near the end of the code template that Anthropic provides in create-viz, a skill of the Data Analyst plugin in the knowledge-work-plugins repository.